**Computer toolset class: three accepted options**

The computer toolset class, in beta in the Claude Python and TypeScript SDKs, takes three constructor options: `configs`, `confirm` and `tool_configs` (TypeScript: `toolConfigs`). They set the enabled members, the callable that approves or refuses calls, and fields for the `tools` entry. The browser toolset class takes those three plus the URL policy, the file policy and the state report. In this Python line, `MyDesktop` is your driver class and `display` and `confirm` are yours.

```python
desktop = MyDesktop(display, confirm=confirm)
```